An application on the TypeScript Agent SDK can receive a predicted next user prompt once a turn finishes. The prediction arrives from Claude Code in a `prompt_suggestion` message, and you opt in by setting `promptSuggestions` to `true`, since the feature is off by default. Do not count on one after every turn: Claude Code skips generating suggestions in some cases, including when the account is at its usage limit or near it.

```typescript
const options = {
  promptSuggestions: true, // default: false
};
```